**The budget ran out, but the expected signal never came**

A handler that watches for only one value can miss a spent budget in Claude Managed Agents (beta). Suppose a thread of a workflow run (one execution of an agent-written, multi-agent program) is waiting on a tool call from the client when the session hits its budget. The open runs pause and the session goes `idle`, but the waiting call changes what it reports: the client sees `requires_action`. The usual value, reported when no tool call is waiting, is `budget_reached`.